**Finding the specifications of the MCP authorization extensions**

Anyone implementing OAuth Client Credentials or Enterprise-Managed Authorization in a Model Context Protocol (MCP) client or server can read how each extension is defined in a single GitHub location. Both specifications are kept in the `modelcontextprotocol/ext-auth` repository, under the directory named `specification/stable`, reachable at https://github.com/modelcontextprotocol/ext-auth/tree/main/specification/stable.